A bakery owner has just heard "yes" from the candidate she wanted for the morning shift. She has a start date and a vague feeling that a dozen things need doing before it, but no list.

The hiring-screener skill in Anthropic's Small Business plugin, published in the anthropics/knowledge-work-plugins GitHub repository, has an onboarding reference for this stretch. It runs from the candidate's acceptance to the end of their first 30 days. It tells Claude to generate an onboarding checklist when the owner picks someone, organized in six groups:

1. Paperwork
2. Payroll and benefits
3. Access and accounts
4. Equipment
5. People and schedule
6. Learning

Every line on the checklist carries an owner and a date. For the bakery, each task names who handles it and by when.